An ip-legal practice profile, written by the cold-start interview in Anthropic's claude-for-legal repository, is a plain text file that the user can change in three ways. It can be edited directly, or updated with one of these commands:

```
/ip-legal:cold-start-interview --redo
/ip-legal:cold-start-interview --check-integrations
```

The first runs a full re-interview, and the second re-checks what is connected. According to the skill, the parts most often adjusted after first setup are enforcement posture, jurisdiction footprint and watched marks.